**Are the Claude Desktop Chat tab and advanced file analysis still beta?**

*Our internal wiki lists the Chat tab in Claude Desktop as beta. If it has gone GA, did it get switched on for everyone automatically?*

The wiki is out of date, but nothing was switched on automatically. In Claude Desktop v1.21459.0 (2026-07-14), the managed configuration keys `chatTabEnabled` and `chatAdvancedFileAnalysisEnabled` left Beta, which made the Chat tab and advanced file analysis generally available. That release left availability and defaults unchanged, and both features remained opt-in. An administrator still had to enable each one, either with those MDM keys or with the JSON equivalents:

```json
{
  "chatSurface": {
    "enabled": true,
    "advancedFileAnalysis": true
  }
}
```